A pet-adoption site keeps its front-end components and server code in one repository, with a single test configuration that simulates a web page. A developer has just written a server function that asks Claude for a short animal bio, and he plans to drop its tests into the same setup.

That setup does not fit. The Anthropic TypeScript SDK (`@anthropic-ai/sdk`) supports Jest 28 or greater with the `"node"` environment, while the `"jsdom"` environment is not supported at this time. He has two things to verify: that the project's Jest version is at least 28, and that the tests exercising the SDK run under `"node"`. Component tests that never touch the SDK are outside this requirement, so only the bio function's tests have to leave `"jsdom"`.